**I had `context_token_threshold` at 20,000 in `compaction_control`. Moving to server-side compaction on the `anthropic` Python SDK 1.x, I can just copy 20,000 across, right?**

The mapping is right, but that number is too low. The old `context_token_threshold` does become the `value` of the `trigger` in the `compact_20260112` edit. However, the Claude API's minimum for that trigger is 50,000 input tokens, so a 20,000 threshold must be raised to 50,000:

```python
runner = client.beta.messages.tool_runner(
    ...,
    betas=["compact-2026-01-12"],
    context_management={"edits": [{"type": "compact_20260112", "trigger": {"type": "input_tokens", "value": 50_000}}]},
)
```

A threshold that already meets the minimum, such as 100,000, carries over as it is. Server-side compaction is a beta feature, enabled here through `compact-2026-01-12`. Mention the raised value to whoever maintains the code, since it differs from the original setting.